Imagine this sequence with async tools in the Claude Messages API. The application sends a result with `status: "running"`, Claude's response is cut off by `max_tokens`, and the application discards that response. It then appends another result for the same call. In `messages`, the two results now have no response from Claude separating them. Discarding an empty response has the same effect. The API rejects the request with the 400 error `each tool_use must have a single result`.